Switching providers won't change one default on a self-hosted Claude Managed Agents server. Whether model calls go to the Claude API, Amazon Bedrock, Google Cloud, Microsoft Foundry or your own gateway, a model released after the server has `system.message` events turned off. To turn them on for that model, first read up on the model entry setting that concerns them, `system_message_supported`.